**The `slack_parent_channel` member of `items.sources`**

`slack_parent_channel` is a settings-level member of `items.sources.environment_id` and `items.sources.guest_policy` in the Anthropic Terraform provider's `anthropic_beta_claude_tag_slack_channels` data source. The `sources` attribute says which level each setting of a Slack channel comes from. This member has a read-only string named `slack_channel_id`, and its value is the parent channel's identifier, starting with `slch_`. The field name does not include the word "parent"; only the member's name does.

```
items.sources.environment_id.slack_parent_channel.slack_channel_id
items.sources.guest_policy.slack_parent_channel.slack_channel_id
```